**Choosing a model for a ticket classifier**

A help-desk team labels every incoming ticket with a category and a priority, and its database accepts only one fixed JSON shape. The team is comparing several Claude models and wants to know which can be held to that shape.

The feature is structured outputs in the Claude API: JSON outputs (`output_config.format`) and strict tool use (`strict: true`). These models support it:

- Claude Fable 5, 5.1 and 5.2
- Claude Mythos 5, 5.1 and 5.2
- Claude Opus 5.6, 5.5, 5 and 4.8
- Claude Sonnet 5.6, 5.5 and 5
- Claude Haiku 5.5 and 4.5

Four earlier models support it as well: Claude Opus 4.7, Claude Opus 4.6, Claude Opus 4.5 and Claude Sonnet 4.6. One exception applies: in a CMEK organization, structured outputs are not available for Claude Fable or Claude Mythos models.